The privilege-log-review skill, which Anthropic ships in the litigation-legal plugin of the claude-for-legal repository, notes that courts typically separate work product into two kinds. Opinion work product receives stronger protection, and fact work product is treated as distinct from it. The skill adds that waiving fact work product does not automatically waive opinion work product. It offers this distinction when explaining why work-product waiver is narrower than waiver of attorney-client privilege.